**Stopping a destructive command or keeping a record of tool calls**

To halt a destructive shell command or an unauthorized file access before an agent carries it out, you need code that runs ahead of the operation. To keep a log of the agent's tool calls for debugging, analytics, or compliance, you need code that runs when those calls happen. Both needs are met by one Claude Agent SDK feature: hooks, which are callback functions triggered by agent events.